In the example user profile returned by the Claude API's `GET /v1/user_profiles/{user_profile_id}` endpoint, the entity has an `account_status` of `"active"`, a `country` of `"US"`, an `entity_type` of `"business"` and a `reference_id` of `"user_12345"`. Its `onboarded_at` timestamp is `"2024-11-02T08:15:00Z"`, while `email_hash` and `name_hash` are shown as null. All seven of these values sit together in one nested object named `external_user_details`.